A data engineer reads the bot's explanation of a failing pipeline and thinks it is wrong. She remembers that her team changed a table definition around midday, and the write-up doesn't mention it.

With Anthropic's oncall-kit, she pushes back in the thread as she would with a colleague. `ONBOARD.md` gives this example:

> "could this be the schema change from noon instead?"

The kit's standing rules require the Claude on-call agent to treat her pushback as a hypothesis. It must check the idea against the data and return with evidence either way, and it must never defend its first answer. `ONBOARD.md` explains the reason: the engineer has context that the agent doesn't, and the setup is designed around that.